**Q: Some of our maintenance records have garbled or ambiguous dates. What does the lockout logic in morning-plant-pulse do with them?**

The lockout list of the morning-plant-pulse skill, in the Claude for Manufacturing plugin, names the machines to lock out, and it has a rule for each case. A closed record whose date cannot be read lists the machine when it is down, or when its output has stopped while other machines run. Otherwise the machine is named in `cannot_tell`, a field under the `lockout` key of `pulse_model.json`.

An ambiguous date is resolved toward the later reading within a limit. A date like 12/4/2026 counts as the later of 4 December and 12 April that is no later than tomorrow.